# Worked example: a bearer token for the self-hosted Agent Proxy in Kubernetes

Priya runs the self-hosted Agent Proxy in Kubernetes and wants it to hold the token for `api.example.com`, leaving only the reference `secret:example-api-token` on claude.ai. In each command she replaces `<context>` and `<namespace>` with the proxy's cluster context and namespace.

She begins in her own Bash terminal, creating a Secret that contains nothing but the value. She pastes the token when the command waits:

```bash
read -rs TOKEN && [ -n "$TOKEN" ] && printf 'Bearer %s' "$TOKEN" | kubectl --context '<context>' -n '<namespace>' create secret generic example-api-token --from-file=example-api-token=/dev/stdin; unset TOKEN
```

It prints `secret/example-api-token created`.

Next comes `secrets.yaml`, the proxy's secrets file. The key is the entry's id, `material` is the path where the pod will mount the Secret, and `allowed_hosts` is where the value may go:

```yaml
example-api-token:
  material: file:/etc/agent-proxy-secrets/example-api-token
  allowed_hosts: [api.example.com]
```

From the folder holding that file, she loads it into a ConfigMap:

```bash
kubectl --context '<context>' -n '<namespace>' create configmap agent-proxy-secrets-file --from-file=secrets.yaml
```

Her pod spec then gains three things. `SELF_HOSTED_AGENT_PROXY_SECRETS_FILE` is set to `/etc/agent-proxy-config/secrets.yaml`. The `agent-proxy-secrets-file` ConfigMap is mounted read-only at `/etc/agent-proxy-config`. A projected volume with `defaultMode: 0440`, listing `example-api-token` under `sources`, is mounted read-only at `/etc/agent-proxy-secrets`. Her pod already sets `fsGroup`, so she keeps it. Without one, she would have used a group that only the proxy's user is in.

After rolling out the change, she waits for the rollout and confirms that `/readyz` answers 200. The check can't wait, because an unparseable secrets file keeps the proxy from starting, and a long outage can end running runners. Had it failed, she would have looked for `secret config:` in the log, fixed the file, and restarted the proxy.